**Turning tolerable rework into a required score**

If a team can absorb 5 manual checks per month, each lasting about 5 minutes, and it processes 50 reports monthly, it can tolerate errors on 10% of them. Any Claude model it adopts therefore has to be right 90% of the time. That arithmetic comes from Claude Academy's fictional consultancy Meridian, which uses a single prompt to extract the top risk, schedule status, and project ID from Markdown project reports. The resulting 90% is Meridian's accuracy floor, the minimum share of correct cases before a model ships.